# Practice problem: a nine-hour render on Claude Platform on AWS

**Setup.** A studio runs Claude Managed Agents (beta, header `managed-agents-2026-04-01`) on Claude Platform on AWS. Its MCP server renders video, and one job takes nine hours. The plan is to have a subagent call the render tool at 8 p.m., with the last user event sent at that time.

**(a) Can a tool call last nine hours?** Yes, as an MCP Task, which may outlast the usual MCP tool time limit and stay open for up to 24 hours. The session needs async tools, and the MCP server must support the MCP Tasks extension and protocol version `2026-07-28`. The MCP server decides whether this call becomes a task.

**(b) What happens at 2 a.m.?** Six hours have passed since the last user event, so on this platform the session requires reauthentication. It goes idle with an error, and the script never receives the render result.

**(c) Does a `user.message` at midnight fix it?** Not for this plan. Sending one before the 6-hour mark is the right move, but it doesn't reauthenticate a subagent's thread. The render call belongs on the primary thread.

**(d) What differs on first-party Claude Managed Agents?** There, reauthentication can be required once a session is several days old, so the studio would start the render in a new session.

**(e) The render asks which codec to use midway. What then?** A session can't supply input to an MCP Task. Anthropic's server sends a cancel request to the MCP server and closes the call with an error result. It does the same when it ends the script, such as at an interrupt. Even after a cancel request, the render might still complete on the MCP server.